**Sandbox credential-masking options in Claude Code 2.1.224**

`extract`, `onExtractNoMatch`, `decode: "jwt"`, `maskClaims`, `awsPairs`, and `sigv4` are credential-masking options for the Claude Code sandbox, added on August 7, 2026, in version 2.1.224. The pair `extract` and `onExtractNoMatch` handles structured env values. `decode: "jwt"` works with `maskClaims` to mask JWTs with awareness of their format. `awsPairs` and `sigv4` cover AWS SigV4 re-signing. All of them need `network.tlsTerminate`. Claude Code honors them only when they come from user settings, managed settings, or settings passed with `--settings`.